`OTEL_LOG_ASSISTANT_RESPONSES=0` gained a further effect in Claude Code 2.1.354. In detailed beta tracing, it also leaves the `response.model_output` attribute off request spans.

```
OTEL_LOG_ASSISTANT_RESPONSES=0
```

A user who wants `response.model_output` to remain on the spans can unset the variable or set it to `1`.